**Preflight notes: what each language needs before its first Admin API list**

The Claude Admin API lets code manage an organization's members, invites, workspaces and API keys. All SDKs carry it in releases from August 26, 2026 on, and the default client reads an Admin API key (`sk-ant-admin...`) from `ANTHROPIC_API_KEY`. A script that has to see every item can be written in Python, TypeScript, C#, Go, Java, PHP, Ruby or Rust, because each of those SDKs can fetch further pages automatically. Plain curl cannot: `GET /v1/organizations/users?limit=10` returns one page and the caller handles cursor pagination. Four of the languages have a detail to settle first.

**PHP: the version.** Auto-paging through `->pagingEachItem()` needs 0.55.0 or newer. On `$client->beta->organization->users->list(limit: 10)`, the `->getItems()` method gives a single page's items.

**Rust: the feature flag.** Install with `cargo add anthropic --features admin`. Afterwards, remember that `.await` on `users().list(...)` resolves to one page, whereas `.auto_pager()` walks through them all.

**Java: the imports.** Param builders such as `UserListParams.builder()` come from `com.anthropic.models.beta.organization.*`. With `params` built, this loop covers every page:

```java
for (var user : client.beta().organization().users().list(params).autoPager()) { /* ... */ }
```

**Go: the type and method names.** List arguments are typed structs whose names follow `anthropic.BetaOrganizationUserListParams`, and a limit is written `Limit: anthropic.Int(10)`. Anyone arriving from Python should also note that the organization info call `client.beta.organization.retrieve()` is `client.Beta.Organization.Get(ctx)` in Go.